**Runbook: preparing a firewalled Azure vault for a Claude CMEK key**

Use this runbook when the Azure Key Vault that will hold a customer-managed encryption key (CMEK) for Claude Platform or Claude Enterprise denies network traffic by default.

1. **Note the region.** Vaults in `northcentralus` or `eastus2` give the lowest latency.

2. **Read the vault's settings.** This is the first command of the setup, run in the Azure CLI or Cloud Shell:

```bash
az keyvault show --name <your-vault-name> \
  --query "{sku:properties.sku.name, rbac:properties.enableRbacAuthorization, purge:properties.enablePurgeProtection, pub:properties.publicNetworkAccess, net:properties.networkAcls.defaultAction, ipRules:properties.networkAcls.ipRules, uri:properties.vaultUri, tenantId:properties.tenantId}"
```

3. **Check `pub`.** Public network access has to be `"Enabled"`. Private endpoints aren't supported for CMEK.

4. **Check `net` and `ipRules` together.** A default action of `"Deny"` is acceptable only when Anthropic's outbound IP addresses are listed in `ipRules`. The other accepted value is `"Allow"`.

5. **Check your own location.** While `net` is `"Deny"`, run every `az keyvault key` command, such as the one that creates the key, from an address the vault allows.

6. **Check `rbac` and `purge`.** RBAC authorization and purge protection both need to be `true`. If `purge` is `false` or `null`, turn purge protection on before continuing. Tell the vault's owner beforehand that it can't be turned off again.

7. **Record two values.** Copy `uri`, which is the vault URI, and `tenantId`. The person who adds the key in Claude needs both, along with the key name.